**Comparison: Segment-Level AI Help and Contiguous Agent Work at Epic**

Seth Hain, SVP of R&D at Epic, told Anthropic's Jonathan Dahlberg that he had noticed a shift both inside Epic and at health systems. He contrasted two periods, measured back from their conversation.

| | 12 to 24 months earlier | Last eight to 12 weeks |
|---|---|---|
| Scope | Segments of a person's day or workflow | A contiguous block of agent work |
| Human role | Had to jump into the middle | Such moments became fewer and fewer |
| Result | About the same total time spent, with no room for truly new work | A result someone can engage with and spend time on |

His examples of the narrow period were physicians completing notes from the exam-room conversation and Epic staff finding information in a knowledge base. Of the recent change he said, "I think that's why it feels qualitatively different now."

Two of his other answers bear on this transition. On product design, Hain said the user experience must continue to adapt, and that the AI in use today needs to help acclimate people across healthcare to what is still coming. A number of people at Epic, he said, spend a lot of time on how design evolves through these stages as models and agentic capabilities improve.

On people, he picked openness to adapting as the skill that matters most. He paired it with knowledge of care itself. A medical record moving from the emergency department (ED) to the back office, and then to the patient managing follow-ups at home, passes through over a hundred handoffs between individuals. Someone who understands that and has been immersed in it, Hain said, will be able to guide AI tools to create the next generation of software and capabilities.